Linking an internal organization (the one for staff use of Claude) for the Enterprise Frontier Safeguards (EFS) beta requires admin status in the organization that carries customers' traffic and in every organization linked to it. Someone who administers only the internal organization has to ask an admin of both organizations to make the link. This holds even when customers already have EFS. Afterward, that internal-only admin can set up EFS in the Claude Console without help.